A chat outside any claude.ai project can have a tag and still land in the `null` row, which holds usage with no tag value, when a Claude Enterprise cost report is grouped by project tag. The same goes for a tagged session. The reason is that the beta project tag grouping of the Usage and Cost Analytics API reads a project's own tags and nothing else. Getting chat and session tags into the totals is a separate step: including them in the report.